A bakery's loyalty-points site has years of email-based accounts, and its developer fears that regulars who try the Claude login will end up with a second, empty profile.

Sign in with Claude (a Beta Service, subject to change) handles this when the ID token's `sub`, the user's identifier, is new. The app searches for an account with the same email address, which needs the `email` scope, and reads the `email_verified` claim, which is `true` or absent.

- No account has the address: present the privacy policy and the site's own terms, then create an account.
- A match, with `email_verified` `true`: use that account, with no login needed.
- A match, with `email_verified` absent: require one login to that account, even if the browser is already logged in to it. If the user logs in to a different account, don't link it.